# Decision guide: kickoff, model and async tools in Claude Managed Agents

Each run of an agent in Claude Managed Agents is a session, and the kickoff is how that session's work begins. Three questions settle much of the design.

**Does the job end in one checkable deliverable?**
If it produces an artifact, a report, a PR or a dataset, start it with an outcome. An outcome carries a rubric, and the harness grades the work against that rubric and iterates. Each criterion should be explicit and gradeable on its own. "A good report" gives the grader nothing concrete, while "a CSV with a numeric `price` column per SKU" can be checked. A developer who has no rubric yet can draft a starter from the job description and tune it later.

If the job is interactive, use a conversational kickoff. Chat surfaces and human-in-the-loop steering belong here, as do agents that answer a stream of questions or requests. Such an agent does not get an outcome for each answer.

**How hard is the work?**
Default to `claude-opus-5-6`. Choose Claude Fable 5.2 (`claude-fable-5-2`) for the hardest long-horizon work.

**Should the agent stay active while tools run?**
The usual recommendation is to turn async tools on. The agent then continues working and replies to messages while its tool calls execute, and an approval holds only the call that it belongs to. Async tools can add cost, and they can be turned off.

| Job | Kickoff |
|---|---|
| Build one dataset | Outcome |
| Open one PR | Outcome |
| Chat assistant | Conversational |
| Stream of incoming requests | Conversational |